Marco runs operations for a small software company that builds its product on the Claude Platform, Anthropic's API offering. A colleague at a larger firm told him their security tool can see what employees write to Claude, and Marco asks whether his connected tool will show the same thing.

It will not. Through Claude Compliance API integrations, the Claude Platform makes only activity events available to connected security and compliance tools. Conversation content is not part of what the Platform shares through them.

His colleague's firm is most likely on Claude Enterprise, where Claude can make both conversation content and activity events available, once the organization's Primary Owner has turned on the Compliance API and a tool is connected. Anthropic's changelog draws this line between the two account types, so Marco should expect activity events only.